An operations director at a mid-sized investment firm has been asked to list what kinds of building blocks are available before her team plans any AI work. Her analysts sit in the front office and her reconciliation staff sit in the back office, and she wants to know whether both groups are covered.

Anthropic's guide to Claude for the financial industry answers this in its "Getting started" part. According to the guide, the Claude ecosystem for financial services spans four kinds of things: connectors, plugins, partner MCP apps, and ten pre-built agent roles. Those ten roles are for front- and back-office work, so both of her groups fall within the stated scope.

To explore how Claude fits her firm, the guide tells her to visit the Claude for Financial Services page or contact her Anthropic account team at sales@anthropic.com.